**Q: Will `/claude-api latency-optimize` keep re-asking about my cost and quality limits as it goes?**

No, it gathers restrictions once. After the findings in its first reply, it makes a single multiple-choice `AskUserQuestion` call with up to four questions:

- Can cost per task go up?
- How much can quality drop?
- Which latency metric matters most?
- Which requests?

The wording and options are fixed, and each question's first option is labelled "(Default)". Questions that your request already answers, or that the code settles beyond doubt, are left out, and the quality question is skipped when there's no eval. You aren't asked if you want documentation only or have gone away. Where the tool isn't available, the workflow states the defaults and carries on.